An architecture studio's assistant renders several building views at once. The tool's outputs read "Render complete" or "Out of memory," with nothing to say whether the lobby or the roof terrace is meant.

The renders use async tools on the Claude Messages API, where a slow call gets a running result right away and its final output arrives later. Output from such tools should repeat whatever identifies the work, and error messages need that identifier too.

Anthropic's async tool loop tutorial models the habit: its `run_tests` tool begins its output with the package's name. Its Python cleanup code does the same for calls that were stopped, where `packages` maps each call's ID to a package name and `stopped_text` is the failure message:

```python
"content": f"{packages[tool_use_id]}: {stopped_text}",
```

The studio would write "lobby: render complete" and "roof terrace: out of memory."